**Q: On macOS, how do I stop Claude Code from being switched to Opus 4.6 in my project?**

Add a PreModelSwitch command hook (Claude Code v2.1.251 or later), which runs before a requested model switch. This macOS/Linux version reads `to_model` with `jq` and exits with code 2, printing a message to stderr, when the ID contains `opus-4-6`. It also blocks if it can't read the input.

```json
{
  "hooks": {
    "PreModelSwitch": [
      {
        "matcher": "claude-opus-4-6",
        "hooks": [
          {
            "type": "command",
            "command": "TO_MODEL=$(jq -er '.to_model // \"\"') || { echo \"Blocked: can't read hook input\" >&2; exit 2; }; case \"$TO_MODEL\" in *opus-4-6*) echo 'Opus 4.6 is retired for this project. Use a newer model.' >&2; exit 2;; esac"
          }
        ]
      }
    ]
  }
}
```

The `to_model` check matters because unresolvable model IDs run every PreModelSwitch hook. Switches Claude Code makes itself, such as automatic fallback, aren't blocked.